# Decision guide: which memory action do you need in Claude's legacy memory experience?

**First, confirm that you're on the legacy experience.** A small number of Claude users still have it. The signs are Memory listed in Settings > Capabilities, or a setting named "Generate memory from chat history" in the updated Settings layout. If you see Settings > Memory or "Generate memory from chats" instead, you have the new experience and its steps differ.

**You want Claude to have what another AI provider knows about you.** Use the built-in import flow on the web or in Claude Desktop. Start it from the "Import memory to Claude" card on the home screen by clicking "Get started." You can also select "Import" in the Memory section of Settings > Your Claude, which is under Settings > Capabilities in the older layout. Legacy Enterprise plans don't currently have memory imports.

**You want Claude to remember one particular thing.** Add it as an edit. In Settings > Your Claude, choose "Open" or "Manage" next to Claude's memory. The older layout's equivalent is "View and manage memory" in Settings > Capabilities.

**You want to read what Claude has saved.** Follow that same path to view your memory. Claude Duet's working notes aren't included there, and removing them means deleting your Claude Duet data.

**You want a backup, or you're moving to another service.** Ask Claude in a chat: "Write out your memories of me verbatim, exactly as they appear in your memory." Copy the reply and paste it into a local file on your computer.